Claude Platform on AWS shares its vision availability with the Claude API and with Claude Models on Google Cloud (Anthropic managed). Vision is the feature that lets Claude take images as input. On each of these three platforms it is available through the Messages API for all models, and it is available through Claude Managed Agents for all models too. Neither API narrows the choice of model on any of the three.